Four fields of an `mcp_servers` entry need no change when a Claude Messages API request leaves the deprecated `mcp-client-2025-04-04` version of the beta MCP connector for `mcp-client-2025-11-20`: `type`, `url`, `name` and `authorization_token`. The field that goes away is `tool_configuration`. Its job of configuring the Model Context Protocol (MCP) server's tools passes to a new object in the request's `tools` array:

```json
"tools": [
  {"type": "mcp_toolset", "mcp_server_name": "example-mcp"}
]
```

Any old restrictions are rewritten inside that object, which is known as an MCPToolset.